Employees who worry about losing earlier conversations when chat and Cowork merge can expect their history to come along. Projects, chats and session history all carry over, although any session run locally remains on that same computer. This holds for Claude Enterprise organizations that move to the combined experience known as unified Claude.